Before recommending a tool to the members of her craft collective, a coordinator wants to know exactly which jobs it handles for Etsy sellers. Some members care about pricing, others about tags, others about who leads their category.

Competitor Shop Tracker for Etsy, a plugin in the Claude marketplace, includes six skills, each covering one kind of request:

- `compare-etsy-shops` compares a shop with competitors.
- `compare-prices` compares the seller's price with top listings.
- `find-tag-gaps` finds tags that top listings share and the seller's listing lacks.
- `follow-competitor-shops` saves, shows or stops following shops.
- `study-one-listing` looks closely at one public listing.
- `top-shops-in-category` shows a category's leading shops.

The coordinator can match each member's concern to one of these six. The plugin also includes the Makebox connector, which connects to `mcp.makebox.ai`.